# Design note: enforcing a tool policy with Claude Code hooks

**Goal.** Block certain tool calls for every developer, whichever permission mode they choose.

**Mechanism.** Use a `PreToolUse` hook, a command that runs before a tool executes, and have it return `permissionDecision: "deny"`. Claude Code fires these hooks before any permission-mode check, in every mode, `dontAsk` included. The block stands in `bypassPermissions` mode and with `--dangerously-skip-permissions`.

**Interaction with permission rules.** A hook in a settings file or a plugin's `hooks/hooks.json` can't loosen what permission rules restrict. If some other hook returns `"allow"`, deny rules from settings still apply.

**Known gap.** A mod can approve a call that the hook blocked when all of these are true:

1. The machine lacks managed settings.
2. The machine lacks a `managed-mcp.json` file.
3. The session doesn't use `/login` credentials for a Team or Enterprise plan.

The third condition depends on what the session actually runs on. A session using an API key or a long-lived `CLAUDE_CODE_OAUTH_TOKEN` isn't using that login, even when the login is stored. In plan mode, the mod's approval covers only read-only calls, so it can't approve a blocked file edit.

**Managed deployment.** When the organization sets `allowManagedHooksOnly`, hooks in user, project, and local settings files don't run and aren't listed, and the `/hooks` menu shows `Only hooks from managed settings run here`.

**Verification.** For an ordinary hook that never executes, run `/hooks` and confirm that it sits under the correct event. For a hook defined in managed settings, check that the policy is in force instead.